Hooks in Claude Code are handlers that the user defines and that execute automatically at specific points in Claude Code's lifecycle. A hook can take one of five forms: a shell command, an HTTP endpoint, an MCP tool call, an LLM prompt, or a subagent. Hooks are not limited to the command line. They run in the terminal, in the IDE extensions, in the Desktop app, and in cloud sessions.